Devon administers a Claude setup that several product teams share, and he wants requests to say which team's space they belong to. A developer reports that their TypeScript code can attach that identifier on some calls but has no way to do so on others. The project uses the AWS SDK package from the anthropic-sdk-typescript repository, at version 0.6.0.

The identifier in question is the workspace ID. Version 0.7.0 of the AWS SDK package, released on 2026-09-04, added API support for sending a workspace ID on more endpoints than before.

Devon should ask the developer to upgrade to 0.7.0 or later and then recheck the calls they care about. The release covered more endpoints, so each call still needs checking individually.